Reading custom roles in a Claude Enterprise organization takes an Enterprise Admin API key, and an organization-level key is sufficient. Whether the job is to list every role, retrieve a single role, or page through a role's permissions, the scope involved is the one that member and invite `GET` endpoints use: `read:members`. That differs from groups, whose `GET` endpoints ask for `read:rbac_groups`. The role endpoints live under `/v1/organizations/rbac_roles` in the Admin API.